An esports analytics dashboard shows live output from the subagent that breaks down one team's tactics. The Python prototype used an SDK call, and a colleague porting it to a plain HTTP edge function builds the URL by turning the method name into path segments, ending in `/events/stream`.

For a thread in Claude Managed Agents (beta), meaning one subagent's event stream, that translation gives the wrong URL. StreamThreadEvents has `events` in its SDK name and not in its REST path:

```
REST        GET /v1/sessions/{session_id}/threads/{thread_id}/stream
Python/TS   client.beta.sessions.threads.events.stream
Go          client.Beta.Sessions.Threads.Events.StreamEvents
```

The endpoint streams that single thread over server-sent events (SSE). The session-level stream does end differently, at `/v1/sessions/{session_id}/events/stream`. Unlike the SDK prototype, the edge function must set `anthropic-beta: managed-agents-2026-04-01` itself.